**`managed-agents-2026-04-01` and attaching a store in Python**

`managed-agents-2026-04-01` is the beta header for Claude Managed Agents session endpoints, and attaching a memory store counts as a session call. The memory header `agent-memory-2026-07-22` is not the one used for this step. A memory store is a collection of text documents that persists across sessions. With the Python SDK, `client.beta.sessions.create()` receives the agent, the environment, and a writable store entry:

```python
session = client.beta.sessions.create(
    agent=agent.id,
    environment_id=environment.id,
    resources=[
        {
            "type": "memory_store",
            "memory_store_id": store.id,
            "access": "read_write",
            "instructions": "Record project conventions here as you learn them.",
        }
    ],
)
```